**I've been telling my team that removing a channel from Claude Tag erases every trace of it. Is that accurate?**

That overstates it. Some data can outlast a removal, including:

- Certain sessions that were restarted or that expired, together with their transcripts
- Artifacts whose owner is now a person, or that were published before the channel received its current ID
- Workspace notes that Claude saved from the channel
- Files sitting on your self-hosted runners
- Memory and other data belonging to a channel shared across an Enterprise Grid

This list isn't exhaustive, so describe removal to your team as deleting the channel's Claude Tag settings, sessions, and memory with exceptions. The Claude Tag API, which can perform the removal, is in beta for Claude Enterprise organizations only.